# Two kinds of boundary in the Claude Sheets beta

Claude Sheets places a spreadsheet inside Claude, where you, your team, and Claude edit the same cells. It is in beta on Pro, Max, Ultra, Team, and Enterprise plans. Some of its limits concern what a file can do, and others concern how the organization is configured.

The first kind matters to anyone arriving from Excel. Claude Sheets has over 250 functions, formulas that work across tabs, and conditional formatting, and it both imports from Excel and exports .xlsx. Five Excel features fall outside it: print layout, DAX, Power Query, VBA, and macros are all unsupported. For a file that has to stay in Excel, Claude for Excel is the matching product, since it works with the file in that app.

The second kind applies regardless of a sheet's contents. Organizations with HIPAA-ready configurations don't yet have access to Claude Sheets. Organizations with zero data retention (ZDR) for Claude Code do have access, in chat and Cowork, with two qualifications: ZDR doesn't cover Claude Sheets, and Claude Sheets can't be used in Claude Code.

These two organizational cases are easy to confuse. Under a HIPAA-ready configuration the product is unavailable for now. Under ZDR for Claude Code the product is available, but it sits outside the zero data retention arrangement, so being able to open a sheet in chat or Cowork doesn't mean that ZDR applies to it.